After sharing his analysis add-on for Claude Code with another department, Rafael hears that it breaks on some machines where a settings file or helper program never arrived. He wants it to confirm that its own pieces are in place before starting.

Plugin resource validation is the matching pattern in plugin-features-reference.md, from the command-development skill of Anthropic's plugin-dev plugin:

```markdown
---
description: Run analysis with plugin tools
allowed-tools: Bash(test:*)
---

Validate plugin setup:
- Config exists: !`test -f ${CLAUDE_PLUGIN_ROOT}/config.json && echo "✓" || echo "✗"`
- Scripts exist: !`test -d ${CLAUDE_PLUGIN_ROOT}/scripts && echo "✓" || echo "✗"`
- Tools available: !`test -x ${CLAUDE_PLUGIN_ROOT}/bin/analyze && echo "✓" || echo "✗"`

If all checks pass, proceed with analysis.
Otherwise, report missing components and installation steps.
```

`${CLAUDE_PLUGIN_ROOT}` resolves to the plugin directory's absolute path, and `` !` `` executes bash. `test -f` checks the config file, `test -d` the scripts directory and `test -x` the executable tool. Analysis proceeds only if every check passes.